**`CLAUDE_CODE_MCP_STARTUP_WAIT_MS`**

`CLAUDE_CODE_MCP_STARTUP_WAIT_MS` is an environment variable that lengthens or shortens how long the first turn of a Claude Agent SDK session waits for Model Context Protocol (MCP) servers. It goes in the `env` option and requires Claude Code v2.1.274 or later. The value is a ceiling in milliseconds for stdio, HTTP, and SSE servers still connecting, wherever they were configured; `0` skips that wait. The waits for a `permissionPromptToolName` server, an in-process SDK server, and a named server still apply regardless.

```typescript
// an entry in the env option
CLAUDE_CODE_MCP_STARTUP_WAIT_MS: "5000"
```